**I want to put links in our internal wiki that open Claude Code with a prompt already filled in. How long can the prompt be, and which terminal opens?**

These are deep links, in the form `claude-cli://open?q=…`, where the `q` query holds the pre-filled prompt. Claude Code 2.1.85 (March 26, 2026) extended those queries to support up to 5,000 characters, and it added a "scroll to review" warning for long pre-filled prompts.

The terminal choice changed in Claude Code 2.1.84, also released March 26, 2026. From that release, `claude-cli://` links opened in the user's preferred terminal. Before it, they opened in whichever terminal happened to be first in the detection list.